**Your deployment method decides where a route is written**

If you deploy a Claude Enterprise MCP tunnel with Helm, Argo CD, or `kubectl apply`, a new route belongs in the chart values:

```yaml
gateway:
  config:
    routes:
      docs: http://docs-mcp.example.corp:8080
```

That location is `gateway.config.routes`. Running the stack with Docker Compose changes the answer, and two files are involved. The route line goes in `config/mcp-proxy.yaml` beneath `routes`, and its name is also listed in `config/tunnel-client.yaml` beneath `servers`, written as `- name: docs`.